Reviewing transcripts from an agent that drives a desktop CAD viewer, an engineer finds directory paths from his server in the conversation. They arrived inside the message of an exception that his click method never caught.

The computer toolset in the Claude Python and TypeScript SDKs (beta, class `BetaAbstractComputerToolset20260801`) doesn't scrub these. Local paths are left visible in a computer tool's error text, and equally in any text that a tool returns. Both kinds of text are passed to Claude to read, truncated at 4,096 characters.

The fix sits in the driver, the subclass whose methods operate the desktop. Each method should catch its exceptions and raise `ToolError` in Python, or throw it in TypeScript, with wording he writes himself. A message such as "The click failed because the display is disconnected" reports the failure without a path. He should review successful return text for paths as well.